`user_comments[violation["id"]]` retrieves the original text of a flagged comment in Anthropic's Python example of batch content moderation on the Claude API. The expression works because every `id` in the `"violations"` array that Claude is asked to return is the message's position in the submitted batch. Those positions are assigned by `enumerate(messages)` while the prompt is being built, so they double as indexes into the list that was passed in.

```python
messages_str = "\n".join(
    [f"<message id={idx}>{msg}</message>" for idx, msg in enumerate(messages)]
)
```

```python
for violation in response_obj["violations"]:
    print(user_comments[violation["id"]])
```